If you list the history of a Claude Managed Agents memory store (public beta) and the text of each snapshot is absent, you are seeing the default behavior. A listing of memory versions, the per-mutation snapshots with `memver_...` IDs, is metadata-only unless you ask for more. To read the stored text of each entry in the same listing, set the `view` parameter to `"full"`, as in this Python SDK call:

```python
for v in client.beta.memory_stores.memory_versions.list(store.id, view="full"):
    print(v.content)
```